# Four Misconceptions About Message Batches in the Anthropic Rust SDK

A Message Batch is a set of Claude API requests that is submitted as a unit through `client.messages().batches()`, called `batches` below. Four assumptions about it lead to faulty Rust code.

**"Batch entries use `MessageCreateParams`."** They do not. The parameters of each request in a batch are a `BatchCreateRequestParams` value, imported like this:

```rust
use anthropic::types::messages::batches::BatchCreateRequestParams;
```

**"The batch id is only a log detail."** Processing can take up to 24 hours, and the id is the argument that `batches.retrieve`, `batches.results` and `batches.cancel` expect. Save `batch.id` as soon as this line completes:

```rust
let mut batch = batches.create(requests).await?;
```

**"The pause between status checks needs no setup."** A polling loop, which calls `retrieve` repeatedly until the batch finishes, can rest for a minute between calls with the statement below. Run `cargo add tokio --features time` first, because the wait relies on it.

```rust
tokio::time::sleep(std::time::Duration::from_secs(60)).await;
```

**"Succeeded means the whole answer arrived."** A result of `MessageBatchResult::Succeeded(result)` can hold a message that was refused or cut off. The stop reason, which records why the message ended, tells these cases apart. With `StopReason` imported from `anthropic::types::messages`, the check reads:

```rust
match &result.message.stop_reason {
    Some(StopReason::EndTurn) => println!("{}", result.message.text()),
    other => eprintln!("Stopped: {other:?}"),
}
```

Only the `EndTurn` arm treats the text as a finished reply. Every other value is reported separately.